# Troubleshooting: the LLM gateway returns `401` to Claude Code

**Symptom.** Requests to your organization's LLM gateway, the proxy between Claude Code and the model provider, fail with `401`.

**Meaning.** The gateway rejected the credential.

**A cause to check.** Claude Code chooses the HTTP header according to where the credential was set:

| Where the credential is set | Header sent |
| :- | :- |
| `ANTHROPIC_AUTH_TOKEN` | `Authorization: Bearer` |
| `ANTHROPIC_API_KEY` | `x-api-key` |
| `apiKeyHelper` | Both |

A key stored in the wrong variable arrives in a header that the gateway ignores, and `401` is the result.

**Fix.** If you guessed which variable to use, move the value to the other one, re-export it, and test the gateway directly. Suppose the bearer form failed and the value is now in `ANTHROPIC_API_KEY`. In Bash or Zsh, the test's `Authorization: Bearer $ANTHROPIC_AUTH_TOKEN` header gives way to `x-api-key`:

```bash
curl -sS -w '\n%{http_code}\n' -X POST "$ANTHROPIC_BASE_URL/v1/messages" \
  -H "x-api-key: $ANTHROPIC_API_KEY" \
  -H "anthropic-version: 2023-06-01" \
  -H "content-type: application/json" \
  -d '{"model": "claude-sonnet-4-6", "max_tokens": 1, "messages": [{"role": "user", "content": "."}]}'
```

In PowerShell, the hashtable entry `"Authorization" = "Bearer $env:ANTHROPIC_AUTH_TOKEN"` is the one that changes:

```powershell
Invoke-RestMethod -Method Post -Uri "$env:ANTHROPIC_BASE_URL/v1/messages" `
  -Headers @{ "x-api-key" = "$env:ANTHROPIC_API_KEY"; "anthropic-version" = "2023-06-01" } `
  -ContentType "application/json" `
  -Body '{"model": "claude-sonnet-4-6", "max_tokens": 1, "messages": [{"role": "user", "content": "."}]}'
```

Both commands take their values from the shell, so `ANTHROPIC_BASE_URL` and the credential must be exported there. For a gateway that reads bearer tokens, keep the `Authorization` form of either command and set `ANTHROPIC_AUTH_TOKEN`.